`In-Review` is the status that a Model Context Protocol (MCP) SEP enters when formal review begins. Under SEP-1850, accepted on 2025-11-28, the sponsor (the Core Maintainer or Maintainer championing the proposal) initiates that review by moving the SEP from `Draft` to `In-Review` once it is ready. The sponsor also raises the SEP to the Core Maintainers, ensuring that it is presented at the Core Maintainer meeting and that both the author and the sponsor present.